"Spend up to twice what we pay now per lookup," says the manager of a car-parts finder that runs on the Claude API. Mechanics want answers sooner, and the developer is eyeing two paid options, fast mode and hedged requests. Because a cost limit per task is already set, the cost question is not asked again. The developer states each option's price, from its current documentation page, and says whether it fits inside the limit. Had the manager named no limit, the default would be no extra cost, meaning total cost per task stays at or below today's. An option that exceeds the limit is not dropped. It stays in the report with its price, labeled "above your cost limit", and where that limit is the default and not the manager's own, the label says so.